**Paying again for the same manual on every turn**

Dawit builds an assistant for appliance repair technicians on the Claude API. Every request begins with a long service manual in the system prompt and the same tool schemas. That text never changes, yet each turn of each conversation bills it at the full input price.

Prompt caching fits this case. It lets Claude reuse a prefix, meaning the opening part of the prompt, that it has already processed, by storing it temporarily on the server side. Later calls read the stored prefix for a fraction of the input rate instead of reprocessing it. In the Python SDK, Dawit adds one argument to his request:

```python
r = client.messages.create(
    model=MODEL,
    max_tokens=512,
    system=SYSTEM_PROMPT,
    tools=TOOLS,
    messages=messages,
    cache_control={"type": "ephemeral"},
)
```

`MODEL`, `SYSTEM_PROMPT` and `TOOLS` are his own values. The reuse works only as long as the prefix block stays unchanged.